# The Masjidbox plugin for Claude

Masjidbox is a plugin in the Claude marketplace for looking up information about a masjid, the word its listing uses for a mosque. A user first finds a masjid, either by giving its name or by searching near a place. Once the masjid is found, the plugin can read four kinds of information about it: its prayer times, its jumu'ah times, its details, or the donation campaign that it runs. The plugin is read-only, and using it requires no account.

The listing explains where the times come from. When a masjid publishes its own times, those are the times the plugin gives. When a masjid publishes none, the times are calculated with that masjid's method. Every answer, according to the listing, says which of these two cases applies, so a reader can tell a published time from a calculated one.

The plugin is made by Masjidbox and appears in two marketplace categories, Faith and Reference docs. Its developer tier is Verified. In the Claude marketplace, verified plugins come from developers whose identity Anthropic has verified, so the label is a statement about who the developer is.